**Standing instructions in Claude Cowork**

Standing instructions are directions you give Claude once so that you don't repeat your preferences, conventions, or background in every Claude Cowork session. They come in two scopes. **Global instructions** are set for your whole account and apply to all Cowork sessions. A file named `CLAUDE.md` holds instructions for one folder, describing how Claude should work in that folder.